To roll out a new prompt or tool list on the Claude API without invalidating thinking, split traffic by conversation age. Fresh conversations get the new release, while each running one continues with whatever it was most recently sent successfully. Restoring the original prompt is no remedy for a conversation that has since moved to a later one, because its latest `thinking` blocks were generated after that later version. The values to pin per conversation, for the preserved-thinking prefix check that detects edited history, are the `system` and `tools` of its last successful request.